**A string literal in the `case` clause: Go responses on API version 2026-10-21**

In a Go `switch` over the type of a beta Managed Agents event, the branch for an agent message is written with the literal `"agent.message"` once the code runs on v2 of the Claude Go SDK:

```go
switch event.Type {
case "agent.message":
}
```

Earlier code wrapped an enum constant in a conversion, as `string(anthropic.BetaManagedAgentsAgentMessageEventTypeAgentMessage)`. That constant belonged to a one-value enum, meaning the enum type of a required field that can hold just one value, and v2 (Claude API version `2026-10-21`) no longer has those types.